A startup founder dislikes memorizing commands. He has added a web-search plugin to Claude Code and wonders whether he must learn special syntax before he can look into his competitors.

For the Tavily plugin, its marketplace listing says he does not: "Ask Claude to search the web and it will use Tavily automatically." With the plugin installed and authenticated, he can write ordinary requests. One of the listing's example prompts is close to his goal: "research the competitive landscape for AI code editors and cite your sources". Another, for when he has a specific page in hand, is "extract the content from this URL". The listing also suggests "search for the latest developments in quantum computing". Direct commands such as `/tavily-research` exist too, for anyone who prefers them.